Nadia, an events planner, has a Slack GIF she likes and asks whether the file can be made smaller. That request matters, because Anthropic's slack-gif-creator skill tells Claude to apply its optimization methods only when asked to reduce file size, and then to implement a few of them.

Five methods are listed:

1. Fewer frames, through a lower frame rate (10 FPS instead of 20) or a shorter duration.
2. Fewer colors, with `num_colors=48` instead of 128.
3. Smaller dimensions, 128x128 instead of 480x480.
4. Removing duplicates, with `remove_duplicates=True` in `save()`.
5. Emoji mode, with `optimize_for_emoji=True`, which auto-optimizes.

The `save()` method belongs to `GIFBuilder`, the skill's utility that assembles frames into a GIF. Since Nadia has asked, a few of these options apply to her file, for instance fewer colors and a lower frame rate.